**Giving a computer use agent a shell, an editor and custom tools**

*My Claude agent can click around a desktop now, which is great. I'd also like it to run shell commands, edit files, and call a function I wrote. Is there some special place to register those, maybe in the toolset's `configs`?*

There is no special registration step. Put the extra tools in the same `tools` array as the `computer_toolset_20260801` entry in your Claude API request. That pattern covers the bash tool, the text editor tool and your own custom tool definitions alike.

`configs` serves another purpose: it adjusts settings of the toolset's own member actions, such as `zoom`. When naming your function, avoid `computer`, because the toolset can't share a request with another tool of that name. Computer actions are recognizable by `"toolset_name": "computer"` on the `tool_use` block.